Fair use turns heavily on facts, so the question belongs to the attorney and, in the end, to the court. For that reason Claude is not to rule on fair use as a matter of law when it triages a copyright matter. The limit is written into `/infringement-triage`, a skill of the ip-legal (IP Counsel) plugin in Anthropic's claude-for-legal repository.